# Decision guide: using the Auth tab of the MCP Inspector TUI

The Auth tab (`a`) in the MCP Inspector's terminal client holds the OAuth state of the selected HTTP or SSE server. Its fields match those in the web client's Connection Info. Choose an action by what you need.

**You want to know what a token grants.** Read the tab. For a token that can be decoded, it displays issuer, audience, subject, scopes, issued-at and how far away the expiry is from now. An opaque token has no decoded claims, so the tab falls back to `scope` and `expires_in` from the token response. A message that there is no OAuth information yet means that no authorization has happened.

**You want proof that the token is authentic.** The tab does not provide it, because the TUI decodes the claims without verifying the signature.

**You want to start authorization from scratch.** Press `s` while the Auth pane is focused to run **Clear OAuth State**, which also disconnects a live connection. Clearing reaches beyond the TUI: if the authorization server advertises a revocation endpoint, the grant is revoked there too.

**You want to clear the state but keep the grant.** Put `oauth.revokeOnClear: false` on the server's entry before clearing, and the revocation is skipped.

**You want to try sender-constrained tokens.** Press `x` to toggle **Use DPoP**, which applies DPoP (RFC 9449) to that server's tokens. It takes hold at the next connect. The toggle's initial state comes from `oauth.dpop` on the entry, and your change lasts for the current session only, since the catalog file is left unwritten.